**Passing an existing Google credentials object to the Claude client**

*My app already builds a Google credentials object. Can the SDK client for Claude Models on Google Cloud (Anthropic managed) take it directly? We have services in a few languages, Go among them.*

It can in every SDK listed here, when you create the client:

| SDK | Option |
| --- | --- |
| Python | `credentials` |
| TypeScript | `googleAuth` |
| C# | `GoogleCloudClientOptions.GoogleCredential` |
| Java | `.googleCredentials()` |
| PHP | `googleCredentials` |
| Ruby | `google_credentials` |
| Rust | `.auth(credentials)` |

The Go SDK doesn't have this option. Your Go services can pass an `oauth2.TokenSource` as `TokenSource` or rely on Application Default Credentials. In the other SDKs, the credentials object is checked after a token provider and before Application Default Credentials.